**`sidecar_fetch_` reasons in `Release verification failed for Claude Code`**

`sidecar_fetch_` is a prefix to look for in the parenthesized reason of `Release verification failed for Claude Code`, a message from `claude update` or `claude install`. A reason with that prefix means you should run the same command again from your shell. Any other reason means trying the same command again later. Whatever the reason, report the problem with the full message included if it repeats.